A founder budgeting a coding-review bot has a spreadsheet with one discount cell for repeated input, applied to every Claude model under consideration. The comparison comes out wrong because no single figure holds.

With Claude API prompt caching, a request that reuses a stored prompt prefix pays a cache read price, expressed as a multiple of the model's base input price. MTok means million tokens.

| Models | Read multiplier | Read price |
|---|---|---|
| Claude Fable 5.2, Mythos 5.2 | 0.025× | $0.20/MTok |
| Claude Fable 5.1, Mythos 5.1 | 0.025× | $0.25/MTok |
| Claude Opus 5.6, Opus 5.5 | 0.05× | $0.20/MTok |
| Claude Sonnet 5.6, Sonnet 5.5 | 0.05× | $0.10/MTok |

Other models read at about 0.1× base input. The spreadsheet needs a separate read rate per model, and break-even calculations between cached and uncached traffic shift with that rate.